**Overheard in planning: can every deployment move to Claude Opus 5.6?**

Two engineers maintain an agent that uses async tools on the Messages API, so its long data-export jobs are reported as running and their results arrive later. It runs on Amazon Bedrock and on Microsoft Foundry.

**Priya:** I'd like one model everywhere, and I was thinking of Claude Opus 5.6.

**Tomas:** Check it against async tools support first. Amazon Bedrock offers the feature on 10 models: Claude Fable 5.1 and 5, Claude Mythos 5.1 and 5, Claude Opus 5.5, 5 and 4.8, Claude Sonnet 5.5 and 5, and Claude Haiku 5.5. Claude Opus 5.6 isn't among them.

**Priya:** And Foundry?

**Tomas:** That turns on who hosts it. Hosted on Anthropic gets the same 14 models as the Claude API. Ours is hosted on Azure, which has seven: Claude Opus 5.5, 5 and 4.8, Claude Sonnet 5.6, 5.5 and 5, and Claude Haiku 5.5.

**Priya:** So we're on the two platforms that don't list it. Where does it have async tools?

**Tomas:** On the Claude API, both Claude Models on Google Cloud offerings, Microsoft Foundry (hosted on Anthropic), Claude Platform on AWS, and Amazon Bedrock (bedrock-runtime). That last one means InvokeModel, because Converse is excluded, and it isn't available in AWS GovCloud.

**Priya:** Suppose we stay put. What can we share?

**Tomas:** Any of the six that every platform with async tools lists: Claude Opus 5.5, Claude Opus 5, Claude Opus 4.8, Claude Sonnet 5.5, Claude Sonnet 5, or Claude Haiku 5.5. If we add bedrock-runtime later, the InvokeModel and GovCloud limits hold for those six too.

**Priya:** Then it's Claude Opus 5.5 for both deployments.